**Can I pass a plain date like `2026-07-01` to the creation-time filters on the Compliance API local session list?**

No. The filters `created_at.gte`, `created_at.gt`, `created_at.lt`, and `created_at.lte` on `GET /v1/compliance/apps/sessions/local` (the Claude Enterprise list of sessions on users' machines) take full RFC 3339 timestamps, and the UTC offset is required. `2026-07-01T00:00:00Z` is a valid value.

Watch the order of the bounds too. When you send a lower and an upper bound together, the upper one must be later than the lower one, or the request fails with 400 Bad Request. Equal bounds are accepted in one pairing only: `created_at.gte` with `created_at.lte`.

```bash
curl --fail-with-body -sS -G \
  "https://api.anthropic.com/v1/compliance/apps/sessions/local" \
  -H "x-api-key: $ANTHROPIC_COMPLIANCE_ACCESS_KEY" \
  -H "anthropic-version: 2026-10-21" \
  --data-urlencode "created_at.gte=2026-07-01T00:00:00Z" \
  --data-urlencode "created_at.lt=2026-08-01T00:00:00Z"
```